A new user of the Markifact plugin in Claude may need onboarding, or some guidance on how the plugin's workflow runs. The topics involved are discovering and running marketing operations, choosing connections and accounts, and working with files. Within the Google Analytics by Markifact plugin, the skill that covers these topics is named getting-started.